One item is kept briefly when the Claude Messages API compares consecutive requests for prompt cache changes: a fingerprint that makes comparison with the next request possible. Raw prompt text and raw output text from Claude are not stored by Anthropic for this purpose. The feature in question is cache diagnostics, invoked as `/v1/messages` with `diagnostics`. It is eligible for zero data retention (ZDR) on a qualified basis, with restrictions for Covered Models, and it is not HIPAA eligible.